Files or code: which should define the agents and environments of a Go project that uses Claude Managed Agents? The recommendation is files, stored under version control. In-code creation with the Anthropic Go SDK is reserved for situations that require programmatic provisioning, and even then a production system makes the create call in setup rather than in the request path. To sync the definition files, the Anthropic CLI provides the command `ant apply`.